**Q: I finished the Tamberwick Home run in single-agent-loop-kit. How do I know whether the audit got it right, and is there a reference to compare with?**

The support-desk example in anthropics/single-agent-loop-kit includes both. Open `ANSWER-KEY.md` and check the audit's verdicts against it, since it records the verdict each subagent was built to deserve.

For comparison with your own run, `example-run/` holds the plan, results and traces from one real run of the runbook's prompt. A second run sits in `example-run/as-tool/`, where the one change was the `diagnostics` subagent called as a tool.

Timing matters here. The example's README says to read the answer key and the example runs after the audit, and the runbook's prompt tells Claude Code not to open them until you say so.